**Q: I use Claude Code and need to add Twilio to a project. Is there something ready-made for that, and what comes with it?**

Yes. The Claude plugin marketplace lists a plugin called Twilio, found at claude.com/marketplace/plugins/twilio-developer-kit, whose purpose is letting developers build on Twilio from Claude Code. It bundles two things. The first is Twilio's skills, which the listing describes as procedural knowledge for AI coding agents about Twilio's APIs. The second is the Twilio docs MCP server, a server that speaks the Model Context Protocol (MCP) and is tied to Twilio's documentation. Installing the plugin gives Claude Code both parts together.